**Do I have to dig through Marketplace every time I want the Claude page for our Anthropic managed setup?**

Once you've subscribed, you can skip Marketplace. The Claude page in the Google Cloud console has its own address:

```
https://console.cloud.google.com/agent-platform/claude-platform
```

Loading that address is the first of three actions. Next, select the project you're working in. Last, select **Anthropic managed**, which is the choice for Claude Models on Google Cloud (Anthropic managed). This is the same Claude page that the **Manage on Console** button on the Marketplace listing opened right after your purchase, and it holds the button for activating your Anthropic organization or opening the Claude Console.